So that users always know what is actually happening in their accounts, one Claude marketplace plugin says that it draws directly on four kinds of the user's data: fields in the customer relationship management (CRM) system, scores, enrichment, and signals. From these, it claims, every result is grounded in real context, real prioritization and real revenue opportunity. The claim is made in the listing for the Common Room connector.